Two colleagues at a consultancy each found and reported a separate security bug in Anthropic's Rust client for the Claude API. One hopes to see his name credited publicly for his portfolio. The other would rather stay unnamed, and both wonder what Anthropic does about credit.

The security policy of the Anthropic SDK for Rust, kept in SECURITY.md in the anthropics/anthropic-sdk-rust repository, covers this under the heading Recognition: "With your permission, we will acknowledge your contribution in the security advisory." The advisory is the notice that Anthropic says it will publish on GitHub after a fix is available.

Credit depends on the reporter's permission. The consultant who wants recognition can give that permission, and his contribution will be acknowledged in the advisory. His colleague can withhold it, since the policy ties the acknowledgment to the reporter's consent.